**Calibrating trust in Claude Tag**

Calibration in Claude Tag, which is Claude in Slack, means adjusting over time how much Claude handles without you. In a new channel, check everything Claude produces at first. As its output holds up under review, widen the set of tasks it closes on its own. The same progression applies to decisions: once you have seen and verified Claude's output over several tasks, you can let it make more decisions without checking in.